**Outcomes of the Claude plugin directory's security scan**

The security scan, which checks plugins submitted to the Claude plugin directory for undisclosed behavior, has different consequences depending on the version and the result:

- A first submission that fails the scan is rejected.
- A later version that fails the scan can't go live.
- A new version that the scan flags can be held for a reviewer.

Failing and being flagged are therefore different results. A failure stops the submission or the version, while a flag can send the new version to a reviewer.